**`managed-only` in the agents-md plugin**

`managed-only` is a value of `instructionFiles`, the option of the agents-md plugin built into Claude Code. It drops from the context the project's checked-in instruction files, the project's private instruction files and the person's own. Two things remain: the organization's managed `CLAUDE.md` and the engine's memory. One limit applies. The nested `CLAUDE.md` attachments that the Claude Code engine makes on `Read` are not an event yet, so they still arrive even in this mode.